**Q: I figured that setting `"fallbacks": "default"` on every Claude API request guarantees some other model picks up a refused request, whichever model I call. Have I got that right?**

No, it depends on the requested model. In the Claude API's beta Messages API, `fallbacks` opts a `/v1/messages` request into a server-side retry on substitute models after a policy decline, and the string `"default"` asks for the requested model's server-defined default fallback configuration.

```json
"fallbacks": "default"
```

Some models don't support fallbacks. On such a model, a request carrying `"default"` runs on the requested model alone, so if that model declines, the request stays declined. An explicit list of fallback models sent to the same model would instead return a 400 error.